**Anything to do before I switch a Claude Managed Agents tool to `always_ask`? It's served by the SDK's environment worker.**

Yes, move to the latest SDK first. The same goes for `auto`, and for tools served by the SDKs' session tool runner. An older SDK can run every call, even a denied one, so the new `permission_policy` might not stop anything from executing.

The latest release holds a call whose `evaluated_permission` is `ask` until your code sends its `user.tool_confirmation`. The decision itself stays with you: your own event loop allows or denies each `ask`, which `auto` can return too. The types for the new fields also need that release, which is a second reason to upgrade before editing the policy.